**Is the abandoned half of a streamed answer free?**

*New here. Claude Fable 5.2 began streaming, declined partway, and my backup `claude-opus-4-8` finished the job. I figured I'd only pay for the answer I kept.*

Both parts are charged. With the beta `fallbacks` parameter on the Claude Messages API, a decline that happens mid-stream on `claude-fable-5-2` is billed at normal rates. The rescue, meaning the re-run of the same request on the fallback model within the same call, bills at that fallback model's own rates. In your case that is Claude Opus 4.8 pricing for the rescue, not Fable 5.2 pricing.

A decline that arrives before any output is a separate case, covered in [How refusals are billed](https://platform.claude.com/docs/en/build-with-claude/refusals-and-fallback#how-refusals-are-billed).